**`connector_requests.approve` and `connector_requests.deny` (Anthropic Python SDK, beta)**

`approve` and `deny` on `client.beta.organization.connector_requests` decide an organization's connector request in the Anthropic Python SDK. `approve(directory_connector_id)` takes only the ID and calls POST /v1/organizations/connector_requests/{directory_connector_id}/approve. `deny(directory_connector_id, **params)` also accepts extra params and calls POST /v1/organizations/connector_requests/{directory_connector_id}/deny. Both are beta methods, and each returns a `BetaConnectorRequest`. Below, `client` is the SDK client, and the two lines are alternatives.

```python
approved = client.beta.organization.connector_requests.approve(directory_connector_id)
denied = client.beta.organization.connector_requests.deny(directory_connector_id)
```